**Licensing of the Bio-Research plugin**

The Bio-Research plugin in Anthropic's anthropics/knowledge-work-plugins repository has two kinds of components with different terms. Its skills, the analysis workflows, are licensed under Apache 2.0. Its MCP servers, the connected data sources and tools, are provided by their respective authors, and each server's individual documentation gives the terms that apply to it.